`egress.mode: publicInternet` is the default network mode of the `cma-sandboxes` Helm chart for Claude Managed Agents sandboxes on Kubernetes. Its `cma-sandbox-internet` policy permits all outbound IPv4 traffic except 10/8, 172.16/12, 192.168/16, 100.64/10 and the link-local range holding the cloud metadata server. The `cma-sandbox-baseline` policy allows DNS and, inbound, only the dispatcher. On `gke`, the chart also denies `gke.serviceCIDR`, by default 34.118.224.0/20, the Service range new GKE clusters get, which is public address space. Nothing else grants egress, because the template turns off the Agent Sandbox controller's own managed policy.